Old chats and comments don't travel when a project moves from standalone Claude Design to Claude, but they stay readable until December 14, 2026, when the standalone version closes. Following a project link usually leads to the artifact in Claude, so start from the standalone home page instead. The version found there also offers a .zip of all files, unmoved ones included. Editing, chatting with Claude, uploading, commenting, and duplicating are blocked for everyone, since this is the project's read-only copy.